**Reading the `Bedrock` row in `ant auth status`**

`ant auth status` prints a `Bedrock` row, and the `(active)` mark on that row confirms that the `ant` CLI will send Claude requests to Amazon Bedrock. Run it under the same region setting that your real command uses, whether that is `ANTHROPIC_BEDROCK_REGION` or `--bedrock-region`. The check matters because settings such as `ANTHROPIC_API_KEY` or an `ant` profile take precedence over the region.

```bash
ANTHROPIC_BEDROCK_REGION=us-west-2 ant auth status
```